The Zoom Video SDK JWT payload, as the Zoom plugin's Session Join Pattern guide builds it, has five core claims: `app_key` (the SDK key), `iat` (issued-at time), `exp` (expiry time), `tpc` (the session name) and `role_type`. The SDK secret is used to sign the token. In the guide's Python example the payload reads:

```python
payload = {
    "app_key": sdk_key,
    "iat": iat,
    "exp": exp,
    "tpc": session_name,
    "role_type": role_type,  # 0=participant, 1=host
}
```